Explaining code, refactoring a module and finding warnings are the tasks behind three sample prompts for Claude Code on Elixir projects. For an explanation, a user can try "Explain what this Ecto changeset pipeline does." For refactoring there is "Refactor this GenServer module," and for warnings, "Find all compiler warnings in this Phoenix project." These suggestions come from the Claude marketplace listing for Elixir LS, the plugin that integrates the ElixirLS language server.